**We use tool approvals as a pause button: nothing happens until a human clicks approve. That still holds with async tools, right?**

It doesn't. Async tools in Claude Managed Agents (beta, header `managed-agents-2026-04-01`) exist so that the agent can keep going while tool calls are open, and a call that is waiting on your client is no exception. An approval holds back the single call it belongs to. The agent's other work continues while your reviewer decides whether to send `user.tool_confirmation`.

If your design counts on an approval to block an action, reexamine it before setting `async_tools` to `{"type": "enabled"}`. A pending approval tells you that one call is on hold, and it gives no assurance that the rest of the session has stopped.